To review changes to a Claude Enterprise organization's retention settings, or to check on deletions of chat and project data, look in the audit logs. Every action and change related to custom data retention is recorded there automatically. That makes the audit logs the place for monitoring both setting modifications and data deletion events on the Enterprise plan.